**Reading a clipped row in full**

A row in Claude Code's agent view often ends mid-sentence where the terminal edge cuts it off. You can read the whole thing without loading the transcript: a waiting session's exact question, a finished session's result, or a working session's complete status, with any linked pull requests beneath. Select the row and press `Space`; what opens is the peek panel. It stays open while `↑` and `↓` move between neighboring sessions, and `→` attaches to the full conversation. Agent view (`claude agents`) is in research preview.